**If I add scan-plugins to a repo that has no Anthropic credentials yet, the Claude review simply gets skipped rather than erroring out, right?**

Right. The scan-plugins action in anthropics/claude-plugins-community has two ways to authenticate to Anthropic. One is a static key passed as `anthropic-api-key`:

```yaml
with:
  anthropic-api-key: ${{ secrets.ANTHROPIC_API_KEY }}
```

The other is Workload Identity Federation, configured through inputs starting with `anthropic-federation-rule-id`. Set one or the other, not both. When neither `anthropic-api-key` nor `anthropic-federation-rule-id` is set, the scan is skipped as a graceful no-op, which lets you add the workflow everywhere and roll auth out incrementally. The action's static check for unpinned MCP server launchers still runs without auth.